**Q: The Jedox plugin for Claude only has two tools, one for creating a trial and one for getting it. Right?**

Close, but there are three. The Jedox listing in the Claude marketplace, which connects Claude to Jedox's AI-driven FP&A (financial planning and analysis) and performance management software, names these tools:

```
create_trial
gateway_status
get_trial
```

You have the two trial tools, `create_trial` and `get_trial`, and the one you left out is `gateway_status`. The listing gives only these names. It does not describe their parameters or what each returns, so the three identifiers are what the Jedox page itself tells you about its tools.